**Q: My prompt gets assembled from several templates, and I want to see exactly what text goes out to Claude. Can the Python SDK show me?**

Yes. Set the Anthropic Python SDK's logging level to `debug` through the `ANTHROPIC_LOG` environment variable before you run your program:

```bash
export ANTHROPIC_LOG=debug
```

At this level the SDK logs request bodies in addition to a line per request, so the assembled prompt appears in your log output. The other level, `info`, logs only the per-request line and won't show you the text.

Two kinds of content can end up in debug logs: your prompts, and possibly credentials. Keep these logs private for that reason.